`hello_server.py` is the script that the `hello-mcp` container runs in the MCP tunnels quickstart for Claude Platform (research preview). It is mounted read-only into `/app` on the `python:3.13-slim` image, and the `mcp` package is installed when the container starts:

```yaml
hello-mcp:
  image: python:3.13-slim
  working_dir: /app
  volumes:
    - ./hello_server.py:/app/hello_server.py:ro
  command: sh -c "pip install --quiet mcp && python hello_server.py"
  restart: unless-stopped
```

This service is the sample MCP server that Claude calls through the tunnel.